`ZoomMtgEmbedded` is the entry point for Component View, the embeddable UI option of the Zoom Meeting SDK for Web. In the quick start from the Zoom plugin's web reference, it is imported from `@zoom/meetingsdk/embedded`, and `createClient()` produces a client. That client is initialized with a DOM element as `zoomAppRoot` and then joins the meeting:

```javascript
import ZoomMtgEmbedded from '@zoom/meetingsdk/embedded';

const client = ZoomMtgEmbedded.createClient();

await client.init({
  zoomAppRoot: document.getElementById('meetingSDKElement'),
  language: 'en-US',
});

await client.join({
  sdkKey: SDK_KEY,
  signature: signature,
  meetingNumber: meetingNumber,
  userName: 'User',
  password: password,
});
```